**Why Claude Tag says it is disabled in a Slack channel**

A Slack channel where Claude answers only with "Claude is disabled in this channel. Your admin can re-enable it here." has been switched off for Claude Tag. Nobody needs to have changed that channel directly. The workspace containing it may be passing the setting down, or the **Slack** page may be passing it down because **Respond in all channels** is off there. Someone may also have set it on the channel's page. In a setup with per-channel switches, all three routes leave the same control off: **Enable Claude Tag in this channel**.